**Helm, Docker Compose, Argo CD and `kubectl apply`: command conventions**

Helm commands in the Claude Enterprise MCP tunnel compromise response assume `values.yaml` and the name `mcp-tunnel`. An install with another install name uses that name in each of its steps and commands. Docker Compose commands run in the install's deployment directory. Argo CD and `kubectl apply` installs, Kustomize included, follow the Helm instructions wherever their tool has none of its own. All of these conventions hold unless a particular step says otherwise.